**Q: I keep running into the phrase "unanticipated adverse device effect" and I'm new to device studies. What does it cover?**

The term is defined in 21 CFR 812.3(s), which the NIH/FDA protocol template in Anthropic's clinical-trial-protocol skill (anthropics/healthcare repository) quotes in Section 8.3.2. It has two parts. The first is any serious adverse effect on health or safety, or any life-threatening problem or death, caused by or associated with a device, if that effect, problem or death was not previously identified in nature, severity or degree of incidence in the investigational plan or application (including a supplementary plan or application). The second is any other unanticipated serious problem associated with a device that relates to the rights, safety or welfare of subjects.